Students at Marisol's family law clinic keep accepting matters the clinic should send elsewhere, and they miss warning signs in first interviews. She wants one place to record what to ask and what to turn away.

That place is the Intake section of a practice-area guide written by `/legal-clinic:build-guide`, part of the legal-clinic plugin in Anthropic's claude-for-legal repository. It holds four lists:

- **Questions to ask**, which supplement or replace the generic intake defaults.
- **Red flags**, which are surfaced in the intake summary if present.
- **Good-fit criteria**, describing cases this clinic takes.
- **Refer-out criteria**, describing cases this clinic does not take.

Marisol supplies the content during the skill's interview. Because student-facing skills read the guide before producing output, intake then asks the questions she wants asked.